**Am I right that the Code Modernization plugin won't start generating new code until I've signed off on a plan? And what is the "pilot" people mention?**

Yes, that matches the README of the Code Modernization plugin for Claude Code. The plan is called the brief. It is written out phase by phase, you approve it, and the commands never build anything before that approval. This makes `brief` a human approval gate.

A pilot is the first small unit that gets built end to end. Its purpose is to get the lessons from that unit written down before the rest of the system is attempted.